Tasks and notes in a customer relationship management (CRM) system are reachable from Claude through seven tools in one Claude marketplace listing. The task tools, four in all, are named `search_tasks`, `create_task`, `update_task`, and `delete_task`. Notes are covered by `create_note`, `edit_note`, and `search_notes`. The listing that provides both sets is item, described on claude.com as a way to search, analyze, and act on CRM data.